A URL returned by the publish in the current run is the only thing that lets Claude describe a plant's dashboard as "updated" in the Claude for Manufacturing overnight report. When publishing is not possible, the page goes to `pulse-output/` and the user is told "the dashboard was not updated." Readers get a roughly 150-word summary naming the page; they see the whole page in the reply only when nothing could be written. The `morning-plant-pulse` skill sets these rules.